**Four names to keep apart when Claude runs on AWS**

Developers who reach Claude through AWS meet several similar names, and each refers to something different.

*`bedrock-runtime`* is an Amazon Bedrock endpoint. It exposes Claude models through two APIs, `InvokeModel` and `Converse`, with AWS event-stream encoding. A call made this way is slightly different from a direct call to the Claude API, and it presumes an AWS account on which programmatic access has been configured. Either kind of library can make the call: one of Anthropic's client SDKs, which support Bedrock, or an AWS SDK such as `boto3`.

*`bedrock-mantle`* is another Bedrock endpoint, the one behind Claude in Amazon Bedrock. Models available there are called with the Messages API at the path `/anthropic/v1/messages`, and streaming uses SSE.

*Claude Platform on AWS* is an alternative that Anthropic operates. Billing goes through AWS Marketplace, and feature access is typically same-day. Teams already on Bedrock have a migration guide to follow.

*`anthropic_version`* is a field in the request body of an `InvokeModel` call. A developer who sends that call with an AWS SDK such as Boto3 fills in the field personally. That matters because the newest Anthropic SDK release defaults to API version `2026-10-21`, which Claude models numbered 4.6 or lower don't support on Bedrock. The default never touches requests sent through an AWS SDK.

A Python developer who takes the AWS SDK route installs Boto3 with a minimum version:

```bash
pip install "boto3>=1.28.59"
```